A food truck's loyalty bot may award at most 50 points per visit. In the Claude Agent SDK version, a `PreToolUse` hook enforced the cap before the developer's `award_points` function ran, and a `PostToolUse` hook logged the outcome. Where do those checks go in Claude Managed Agents (beta)?

They go in the event loop. A custom tool is one declared as `{"type": "custom", ...}` on the agent and run by your own code. Every call to it reaches your client as an `agent.custom_tool_use` event before you respond, so the handler and the former hook logic sit in the same branch. In Python, with `award_points` as the developer's own function:

```python
case "agent.custom_tool_use":
    if event.input["points"] > 50:            # former PreToolUse logic
        result = "Rejected: the limit is 50 points."
    else:
        result = award_points(**event.input)
        print("awarded", event.input)         # former PostToolUse logic
    client.beta.sessions.events.send(
        session.id,
        events=[{
            "type": "user.custom_tool_result",
            "custom_tool_use_id": event.id,
            "content": [{"type": "text", "text": result}],
        }],
    )
```

Built-in tools differ: reviewing each of those calls takes `permission_policy: always_ask`.